**A window flash or Dock bounce instead of a sound on macOS**

A flashing window, or an icon bouncing in the Dock while Terminal sits in the background, is what Claude Code's default alert can look like in Apple Terminal. Both effects come from a bell character, and they show only if the Terminal profile has its "Visual bell" or Dock bounce option enabled. Claude Code emits that character by default only after finding that the profile's "Audible bell" setting is off. In any other case it emits nothing, so the default in Apple Terminal is silent either way.